**Q: Can I just point cma-sandboxes at a namespace name and let it set the namespace up for me?**

No. The cma-sandboxes Helm chart in anthropics/anthropic-cli does not create its namespace. You create it beforehand and give it this label:

```
pod-security.kubernetes.io/enforce=restricted
```

Passing `--namespace cma` to `helm install` tells Helm where the release goes, but the labelled namespace is one of the prerequisites the chart leaves to you. Creating it early is needed for another reason too: the environment Secret, the dispatcher's TLS Secret and the CA ConfigMap all have to be in that same namespace before installation. A workable order is to create and label the namespace, add those three objects, and then install the chart.